A business lead without legal training types a filing threshold from memory during setup and is not sure he has the number right. The cold-start-interview skill of the corporate-legal plugin, in Anthropic's claude-for-legal repository, tells Claude to check such statements before writing them into the configuration, where it is able to sanity-check them. This covers rule citations, statute numbers, case names, deadlines, thresholds, jurisdictions and registration numbers. If his answer conflicts with Claude's understanding or with something he pasted, Claude is to surface it: "You said the threshold is X; my understanding is Y — can you confirm which goes in the profile? `[premise flagged — verify]`" The skill's reason is that a wrong fact written into CLAUDE.md, the plugin's configuration file, propagates into every future output.